After an update, a mobile developer using Claude Code on Amazon Bedrock watched a request sit for more than ten minutes following a dropped response. He was used to it giving up sooner and trying again, so he assumed the session had frozen and killed it.

The longer wait was deliberate. Claude Code 2.1.354 (December 21, 2026) changed Bedrock requests in two situations, with betas off or after a failed stream, to wait up to 15 minutes and retry less. The change does not apply when `CLAUDE_CODE_RETRY_WATCHDOG` is set.

He can let such a request keep waiting, or undo the change with this environment variable:

```bash
export CLAUDE_STREAM_IDLE_TIMEOUT_MS=300000
```

Because he prefers the way stalled Bedrock requests behaved before 2.1.354, he adds that line to his shell profile.